A logistics company has a Python prototype that tells Claude how many tokens a route-analysis job may use. The team is now porting it to a Java backend and a Go worker and can't find the snake_case fields.

The setting is the task budget, an advisory token total for Claude's whole agentic loop. It is in beta on the Messages API for supported models such as Claude Opus 5.6, with the `task-budgets-2026-03-13` header. Its names differ by SDK language:

| SDK | Parent object | Budget field | Total |
| --- | --- | --- | --- |
| Python | `output_config` | `task_budget` | `task_budget.total` |
| Java, PHP | `outputConfig` | `taskBudget` | `taskBudget.total` |
| C#, Go | `OutputConfig` | `TaskBudget` | `TaskBudget.Total` |

The Java backend therefore sets `taskBudget` inside `outputConfig`, and the Go worker sets `TaskBudget` inside `OutputConfig`. PHP follows the Java spelling, and C# follows the Go spelling.